Reviewing which Claude Enterprise members were signed out everywhere begins with an owner downloading the audit log export in claude.ai. The export covers finished sign-outs only, so an Admin API request (beta) that stopped partway is absent from it. Sign-outs sent through the API and those done with the **Sign out everywhere** action share a single event name, `org_user_trusted_devices_revoked`, which is the value to search for.